**Finishing yesterday's cut-off translations overnight**

A museum's web developer translates exhibit guides during the day, and a few long ones stop at the `max_tokens` limit. She saves what each response gave her for continuing, intending to finish them all in one nightly bulk run on Claude Models on Google Cloud (Google managed).

What she saved are resumption tokens from Resumable Messages, the beta feature (header `resumption-2026-10-08`) that lets a later request continue a stopped turn. Her nightly run is a Google Cloud batch prediction job, and the limit there works in both directions. A request inside such a job can't send a resumption token, and it doesn't receive one either.

The continuations belong in requests made outside the batch prediction job. Each has to come from the Google Cloud project that received the token, within 24 hours of the response that returned it.